Before approving a pull request, a senior reviewer at an events agency reads a junior colleague's new server endpoint for receiving notifications from Zoom. The code parses each incoming request and acts on it immediately. She wants to know what else such an endpoint is expected to do.

The endpoint is a webhook handler, the code that receives Zoom's event notifications. The Zoom plugin in Anthropic's knowledge-work-plugins repository lists two requirements on one line of its REST API troubleshooting guide, `common-issues.md`: verify signatures, and handle `endpoint.url_validation`.

The pull request does neither, so her review has two requests. The handler should verify the signature on incoming webhooks, and it should include handling for `endpoint.url_validation`. She can add a third point from the same guide: Zoom webhooks are delivered at least once, so the handler should be idempotent, meaning safe to run on a repeated event.